**Where Claude API savings start to cost capability**

Some ways of reducing Claude API spend change what the model can do, so overshooting them hurts quality. A team applying such a lever should make a single change, run its eval (the set of tasks with an outcome check), and then keep or revert the change. The first levers needing this treatment are effort and budgets. Everything ranked after them also exchanges capability for cost, whereas earlier levers such as caching and batching leave output quality untouched.